`ISettingService` is a Level 1 service in the Zoom Windows Meeting SDK's tree of singletons. It exposes seven setting contexts at Level 2, and every one is a leaf with nothing below it. The Zoom plugin's singleton hierarchy guide, in Anthropic's knowledge-work-plugins repository, lists them as `IGeneralSettingContext`, `IAudioSettingContext`, `IVideoSettingContext`, `IRecordingSettingContext`, `IShareSettingContext`, `IStatisticSettingContext` and `IWallpaperSettingContext`.